Creating a sandbox environment for testing is what Cyera's Joe Tustin recommends to companies concerned about employees using AI outside official channels. The Principal Technologist for Applied AI reads such use as a sign that a company's staff are innovative and can see the possibilities ahead of them. For that reason, he said in a Claude customer Q&A, he doesn't think shadow AI is a bad metric.